**Q: I thought it'd be handy for debugging if the IDs my MCP tools return had the table name and row number baked in. Any downside?**

There is one. When a Model Context Protocol (MCP) server keeps state across tool calls, it returns a state handle from a creation tool and accepts that string as an argument later. The design guidance in specification version 2026-07-28, which is non-normative, lists opacity as something servers should consider for these handles. A handle that encodes internal structure, like your table name and row number, invites parsing or guessing, while an opaque identifier does not.

So prefer a handle that reveals nothing about how your data is organized. Your server stores the state under that key and looks it up on each call.